**Q: I figured every model call in Claude for Excel produces an `office_agent.api_request` log record. So why is there none when the conversation gets compacted?**

Not every call is logged. At an OpenTelemetry collector delivered by an administrator-managed settings document, such as the one Claude for Government delivers, the auxiliary model calls that the Claude for M365 add-in makes for itself yield no log record. These include context compaction, the short progress headline shown while Claude works, and connection checks. Compaction is represented by the `agent.compaction` span, and such a collector receives spans only while the administrator has turned traces on. A count of `office_agent.api_request` records therefore leaves these auxiliary calls out.